**Q: New to the Claude API here. After I update a Claude Tag Bundle's GitHub repos, what comes back?**

The beta Update Bundle Repositories call returns a `BetaClaudeTagBundleRepositories` object, which describes the GitHub repositories the Bundle gives Claude write or read-only access to. A sample 200 response looks like this:

```json
{
  "bundle_id": "capp_011CZkZjLP1cWxj5EtMmdgbq",
  "read_only_repositories": [
    "acme/docs"
  ],
  "repositories": [
    "acme/api",
    "acme-labs/*"
  ],
  "type": "bundle_repositories"
}
```

Here `bundle_id` identifies the Bundle, `repositories` holds the write-access entries, `read_only_repositories` holds the read-only ones, and `type` is `"bundle_repositories"`.